`initial_events` lets `client.beta.sessions.create()` in the Python SDK both create a Claude Managed Agents session and deliver its first message. The call references an agent created earlier and an environment (the template for the session's container) by ID, and the array carries a `user.message` event holding a text content block:

```python
session = client.beta.sessions.create(
    agent=AGENT_ID,
    environment_id=ENVIRONMENT_ID,
    initial_events=[
        {"type": "user.message", "content": [{"type": "text", "text": "Review the auth module."}]},
    ],
)
```